**Field-mapping rows in the `custom-connector` skill**

In the `custom-connector` skill of Anthropic's Claude for Manufacturing plugin, each row of a field mapping keeps its evidence. A row records its source field, the original value and unit, the proposed destination, the transform it needs, its status, the owner role who confirms it, and the open question. Status reads *proposed* until instance evidence exists and becomes *confirmed* only after Step 10, the test against real customer data. A field with no honest destination is listed as unmapped, together with the reason.